**Status line that flips from "thinking" to "responding"**

*My little command-line helper goes quiet at the start of a Claude stream, and users assume it froze. Is there any signal in the TypeScript SDK that tells me which phase just started?*

Yes: `content_block_start`. A streamed Claude API message is made of content blocks, and this event announces each new one. The block's kind is in `event.content_block.type`, which is `"thinking"` for reasoning and `"text"` for the answer. With `stream` coming from `client.messages.stream(...)`:

```typescript
for await (const event of stream) {
  if (event.type === "content_block_start") {
    switch (event.content_block.type) {
      case "thinking":
        console.log("\n[Thinking...]");
        break;
      case "text":
        console.log("\n[Response:]");
        break;
    }
  }
}
```

This marker is especially handy on Claude Opus 5.6 and Claude Sonnet 5.6, where a thinking summary arrives only when its block finishes. The content itself comes separately, in `content_block_delta` events.